An owner may be paying tax from which they are exempt when a purchase made for resale carries sales tax, so that charge calls for a flag. Real job cost gets hidden when freight sits in overhead, so shipping charges on a job's materials belong with the materials as job cost. These two treatments of vendor bills are given to Claude in the coding rules of the ap-processor skill in Anthropic's small-business plugin.